Amara is configuring an HTTP step in her company's automation tool to fetch the service accounts in a workspace. The form has a table for request headers, and she wants to know which Anthropic-specific ones she can add and whether any of them must be filled in.

The Claude API's beta List Service Account Workspace Members endpoint, `GET /v1/organizations/workspaces/{workspace_id}/service_accounts`, accepts two such headers, and both are optional. The `anthropic-version` header takes a string, for example:

```
anthropic-version: 2026-10-21
```

The `anthropic-beta` header takes an array of `AnthropicBeta` values. Amara adds the version header and leaves the beta one out.

Authentication is separate and required. She sends an OAuth access token with the `org:admin` scope in the `Authorization: Bearer` header, because the endpoint does not accept Admin API keys.